The number of files that a rewind left alone because a backup had failed is reported as `skippedForFailedBackup`, on dry runs as well as real ones, since version 0.3.347 of the Claude Agent SDK for TypeScript. A file with a failed backup stays untouched, as do files created since. They are tallied in `skippedLinks` and kept out of a dry run's `filesChanged`. All three fields belong to the result of `rewindFiles()`.